**Q: In the Zoom Meeting SDK for Windows, what can I read off a live transcription message? I need the text and who said it.**

Live transcription messages arrive as an `ILiveTranscriptionMessageInfo` object, and the Zoom plugin's Windows captions example (anthropics/knowledge-work-plugins repository) calls three methods on it. `GetMessageContent()` gives the text as a `const zchar_t*`. `GetSpeakerID()` identifies the speaker, and the example reads it into an `unsigned int`. `GetMessageOperationType()` returns an `SDKLiveTranscriptionOperationType`, which the example compares with `SDK_LiveTranscription_OperationType_Complete` so that it handles only complete messages. Here, `messageInfo` is the `ILiveTranscriptionMessageInfo*` passed to the handler:

```cpp
SDKLiveTranscriptionOperationType opType = messageInfo->GetMessageOperationType();
if (opType == SDK_LiveTranscription_OperationType_Complete) {
    const zchar_t* content = messageInfo->GetMessageContent();
    unsigned int speakerId = messageInfo->GetSpeakerID();
    // ...
}
```